**`session.status_idle` is not proof of a finished task**

`session.status_idle` reports that a Claude Managed Agents agent has stopped and awaits input, which is weaker than saying that the work is done. The agent may be waiting for a `user.message`, but it may instead be blocked until a `user.tool_confirmation` or `user.custom_tool_result` arrives, or paused because the session budget cap was reached. The attached `stop_reason` gives more information. The absence of the event also proves little: with async tools, a call can wait on the client with no idle event sent.